# Help-desk replies: three requests about the `ant` CLI

These replies concern `ant`, Anthropic's command-line client for the Claude API. Subcommands that start with `beta:`, such as those for Managed Agents, set the `anthropic-beta` header automatically.

**Request: "I only want to know when each version of my agent was created."**

List the versions and trim each record. The braces select the `version` and `created_at` fields, and `jsonl` prints each trimmed record as its own line of JSON. `$AGENT_ID` stands for the agent's ID.

```sh
ant beta:agents:versions list --agent-id "$AGENT_ID" --transform '{version,created_at}' --format jsonl
```

**Request: "When a lookup fails, I want only the message from the error response."**

Errors have their own shaping flag. Give `--transform-error` a path into the error response, the same way `--transform` takes a path into a successful one. This call uses a made-up ID to show the effect, and the result is the bare message:

```sh
ant beta:agents retrieve --agent-id bogus --transform-error error.message -r
```

From `ant` 2.17.0 that message is written to stderr, and earlier versions write it to stdout. The request's method, URL and status go to stderr in both cases.

**Request: "The completion command works for my colleague in zsh but not for me in PowerShell."**

Check for missing quotes. Unquoted, `@completion` looks like a variable to PowerShell, which removes it from the command line. The quoted form takes one of four shell names:

```sh
ant '@completion' zsh
ant '@completion' bash
ant '@completion' fish
ant '@completion' pwsh
```

Setup notes shared across a team should keep the quotes in every variant, so that a line copied into PowerShell still passes the argument to `ant`.